**How many seconds will caching save on a small prompt?**

*My manager wants a number. Our Claude API classifier has a short prompt, and I told her prompt caching makes everything faster.*

That promise may not hold for your classifier. The time that prompt caching saves grows with the part of the prompt that is cached. On a long prompt the saving can be large. On a short prompt it can be too small to measure, even in cases where the cost saving is large.

Measure time to first token with and without caching before quoting anything. If the seconds don't move, caching is not a latency lever for this workload. You may still keep it, but that becomes a cost decision, argued from the bill and not from response time.